The maker of a sales-call coaching app wants customers warned before their monthly allowance for the app runs out, and has begun estimating usage to guess when to alert them. The app can't see the allowance or how much of it is used.

Anthropic sends these warnings itself under Linked billing, the beta Claude Platform OAuth feature that charges an app's Claude API usage to the customer's Claude organization. The allowance is the app's spend cap, a monthly limit in US dollars. Anthropic emails the customer's Admin and Billing members when spend reaches 80 percent of the cap, and again when it reaches the cap. With a $200 cap, the emails correspond to $160 and $200. A $0 USD cap is the exception and triggers neither. Anthropic doesn't guarantee that an email is sent or delivered, and some organizations receive none.